The IT director of a hospital group prefers to adopt new technology through an outside solutions provider, and she asks which providers plan to include Anthropic's AI in what they deliver to hospitals. HCLTech is one answer. An article dated Oct 21, 2026 on Anthropic's Claude enterprise announcements page reported that HCLTech joined the Claude Partner Network as a Global Premier partner. It said that HCLTech would bring Claude into the solutions it provides for four kinds of organizations: banks, hospitals, telecom companies and manufacturers. Hospitals are on that list, which makes HCLTech relevant to her shortlist. The article put this in the future tense ("HCLTech will bring Claude into the solutions it provides"), so as of Oct 21, 2026 it described what was to come.